Because a major Zoom SDK release may break existing code, six areas deserve a look during such an upgrade: newly required headers (COOP/COEP), the minimum platform version, the permissions an app needs, the names and signatures of events, how authentication works, and how initialization proceeds. The partner-built Zoom plugin for Claude, in the anthropics/knowledge-work-plugins repository, collects these items as a breaking-changes checklist inside its SDK Upgrade Guide for the Meeting SDK and Video SDK.